**Q: Can the WeWeb plugin for Claude create pages, or only handle table data?**

It handles pages too. The WeWeb plugin in the Claude marketplace, which is for building WeWeb projects using Claude, lists tools (named operations Claude can call) for page building alongside its table tools. Three of them are `createPage`, `addSection` and `addElements`. As the names indicate, `createPage` creates a page, `addSection` adds a section, and `addElements` adds elements. These fit the listing's broader statement that WeWeb MCP, its name for the integration, lets users use all the features of WeWeb's no-code editor through Claude.